A nonprofit's grant-tracking agent keeps several funder websites open while Claude moves among them. Its developer wrote one reply builder that attaches a line of text and a screenshot to every browser action, tab operations included.

The browser use toolset on the Claude API needs two reply shapes. For most member tools, the `tool_result` (the block that reports the outcome) may contain `text` and `image` blocks and may add a single `browser_state` block. The tab-management members are stricter: their result consists of the `browser_state` block and nothing else, so the text and screenshot have to be left off.

The reply builder should branch on the `name` in the `tool_use` block. In both branches, the result also echoes `toolset_name` as `"browser"`, because a member result that omits that field is rejected.